You edited the egress gateway or MCP settings of your self-hosted Claude Managed Agents server, restarted it, and it didn't come up. Check two things. First, look for an egress value, such as a header list in `egress.swap_header_names` or a host list in `egress.allowed_hostnames`, that you added while `egress.gateway_enabled: true` is missing. Second, look for an MCP host written once without a port and again with one in `mcp.allowed_hostnames`. On Docker Compose, the restart succeeds even when the server can't start, so confirm that `docker compose ps cma-server` shows `healthy`.